An enterprise architect has to recommend how her company should bring AI into its security work, and the departments disagree: developers want a tool of their own, operations wants nothing new, and leadership wants consultants. In announcing the Claude Security public beta, Anthropic said organizations can adopt Claude's security capabilities through whichever of three paths fits how they already operate. The first is directly in Claude Security, the code scanner available to Claude Enterprise customers. The second is embedded in a platform they trust, through technology partners such as Palo Alto Networks or SentinelOne, which are integrating Claude Opus 4.7. The third is with a services team guiding the rollout, from firms such as Accenture or Deloitte. Each department's preference matches one of these paths.